Kenji, a retired electrician on Claude Free, answered a long set of research questions from Anthropic some time ago and now wants to know what personal details were involved. The tool he most likely used is Anthropic Interviewer, the Claude-powered research survey tool that runs on the Free, Pro and Max plans. It processes personal data, and Anthropic describes that processing separately for two periods in its Privacy Center. One description covers the personal data that Anthropic Interviewer processes for interviews completed after March 23, 2026. The other covers the personal data it may have processed for interviews completed in December 2025. Kenji first needs to work out when he completed his interview. If he finished it in December 2025, the December 2025 description applies, and if he finished after March 23, 2026, the newer one does.